Always choosing the items at the top, or gravitating to round numbers, are habits that bias a hand-picked audit sample without the tester noticing. Guarding against them, choosing with no specific pattern, and making sure the picks are spread over the whole population period are the instructions that Anthropic's finance plugin gives for one SOX sampling approach. They make up the method for haphazard selection in the plugin's audit-support skill, part of the knowledge-work-plugins repository.